**Catching catalog mistakes before registering**

Broken JSON, an omitted required field, or an invalid plugin entry in `.claude-plugin/marketplace.json` can all be found before a Claude Code plugin marketplace is registered. One shell command tests for these problems and prints `✔ Validation passed` as its last line if the file is valid. It does not notice a `source` path to a missing directory, which fails later during install. The command is `claude plugin validate`, given the marketplace directory:

```bash
claude plugin validate ./my-marketplace
```